**Q: Before giving an agent write access to long-lived notes, I want a safety net. Should I build my own nightly snapshot job for change tracking?**

Look at what's built in first. Memory stores in Claude Managed Agents (public beta) record a memory version, with an ID like `memver_...`, every time a memory is created, modified or deleted. Each version is an immutable snapshot, and together they give you three things. You get an audit trail of how each memory changed. You can roll back to a specific point in time when an update turns out to be wrong. And you can redact a particular version when it captured text that shouldn't stay in the history, such as a token written by mistake.